Asking Claude a question about a picture takes two pieces inside one user turn: the picture and the words. In TypeScript, with `@anthropic-ai/sdk`, both travel in an array assigned to the message's `content` field, and the request is made with the ordinary `client.messages.create` method of the Claude API. The words sit in a `type: "text"` block. The picture sits in an image block, marked `type: "image"`, whose `source` object provides it.

```typescript
const content = [
  {
    type: "image",
    source: { type: "base64", media_type: "image/png", data: imageData },
  },
  { type: "text", text: "What's in this image?" },
];
```

Here `imageData` is the base64-encoded PNG.